**Listing local sessions across readable organizations**

To see the sessions that users ran on their own computers in Claude apps, signed in with their organization accounts, a caller of Anthropic's Compliance API asks for a list of local sessions. The list covers the organizations that the key may read. The request uses the GET method on a path with no session ID in it:

```
GET /v1/compliance/apps/sessions/local
```